`--google-cloud-project` sets the project ID that the Claude Platform `ant` CLI uses when calling Claude Models on Google Cloud (Anthropic managed), and `ANTHROPIC_GOOGLE_CLOUD_PROJECT` is its environment variable counterpart. A second pair carries the workspace ID: the flag `--google-cloud-workspace-id` and the variable `ANTHROPIC_GOOGLE_CLOUD_WORKSPACE_ID`. Supplying both IDs is the second setup step, after Google Application Default Credentials are in place. When the IDs are given as flags, `ant auth status` needs those same flags in order to confirm that the CLI uses them.